When the content for a talk already exists as notes, research or a written document, what's missing is the slides. The Claude app can supply that first version: Claude summarizes the text, arranges it as a PowerPoint deck and returns the file. Formatting and final touches are then left for the person to add by editing the presentation directly. This works through Claude's file creation feature, which covers presentations along with spreadsheets, documents and PDFs.